A molecular biologist has absorbance readings from two generations of small-volume spectrophotometer, one saved as .tsv and one as .csv. Their model names are close, and she is unsure which parser fits which.

Anthropic's Bio-Research plugin includes the instrument-data-to-allotrope skill, which lists five UV-Vis spectrophotometry instruments with native parsers in the allotropy library, each identified by a Vendor enum value. Three are Thermo Fisher NanoDrop models: NanoDrop One (`THERMO_FISHER_NANODROP_ONE`, .csv or .xlsx), NanoDrop Eight (`THERMO_FISHER_NANODROP_EIGHT`, .tsv or .txt) and NanoDrop 8000 (`THERMO_FISHER_NANODROP_8000`, .csv). The other two are Unchained Labs Lunatic (`UNCHAINED_LABS_LUNATIC`, .csv or .xlsx) and Thermo Fisher Genesys 30 (`THERMO_FISHER_GENESYS30`, .csv). NanoDrop Eight and NanoDrop 8000 are separate entries. Her .tsv file matches only the Eight among these five, while a NanoDrop 8000 .csv takes the 8000 identifier.